**`availableModels` and Cowork**

An `availableModels` list in Claude Code server-managed settings, the configuration that Owners define on claude.ai under **Organization settings > Claude Code > Managed settings**, doesn't extend to Cowork on Enterprise plans. claude.ai doesn't apply the list there. The delivery mode makes no difference: the result is the same in organization-wide mode, with one configuration for the organization, and in group-based mode, with a separate configuration per group.